**Troubleshooting: a settings change shows null, and the report says "off"**

*Symptom.* A report built on the Claude API's `GET /v1/compliance/activities` endpoint lists a setting as "off" before or after a change, but the raw entry has `null` in `previous_value` or `current_value`.

*Cause.* The report treats null as false. In the `updates` array of a `ClaudeOrganizationSettingsUpdated` activity, `previous_value` is the value just before the change and `current_value` is the value just after it. What null means depends on the entry's `type`.

*Fix.* Interpret null per setting.

For `keyless_sign_in_enabled`, the setting that allows members to use the API without an API key by signing in to an app, a null `previous_value` means the organization had never set it. In that state keyless sign-in was on, which is the opposite of what the report printed.

Two types cover organization-wide defaults in the standalone Claude Science desktop app. `claude_science_featured_connectors_default_changed` says whether featured connectors that were not set individually are on for members, and `claude_science_featured_skills_default_changed` says the same for featured skills. Null in either one means that no organization-wide default exists, so the plan default applies. When the null is in `current_value`, this change is the one that removed the default. Label it "plan default".

The list types work differently. `claude_science_featured_skills_enabled_list_changed` and `claude_science_featured_skills_disabled_list_changed` hold arrays of skill ids that were individually turned on or off for members in that app. Here null and an empty list mean the same thing: no skills are on that list. Print "none" for both.